**Claude says I have to be an owner of the GitHub org to link it. I am the owner. What's going on?**

Check whether your Claude organization has zero data retention (ZDR) enabled for Claude Code. When it does, trying to link GitHub under Organization settings > Git providers (claude.ai/admin-settings/source-control) may show an error telling you that you need to own the GitHub organization, even when you already do. In that situation the message points at the wrong cause. The real obstacle is ZDR: linking the Claude GitHub App would require Anthropic to store your organization's GitHub connection, and ZDR forbids that. Your Anthropic account team can discuss the ZDR configuration if you need the link.